**Failed-upgrade procedure for self-hosted Claude Managed Agents**

The recovery procedure for a failed upgrade of self-hosted Claude Managed Agents has three steps. Read the logs: the migration log for the database schema change that precedes server startup, and the server log for what follows. Fix the cause that they reveal. Then start the new release again. Starting it again is fine for the database, because the migration is safe to repeat.